Arm 3, the fixed harness run with `drop_block`, passes the three-arm protocol on two criteria. First, the test slice yields no `prefix_binding_mismatch` entries, the entries that mark a `thinking` block whose preceding conversation was edited on a Claude API model with preserved thinking, such as Claude Fable 5.2; model-check entries are tallied apart. Second, the eval score falls within noise of Arm 1, the score of the original harness. A zero count is meaningful only on a slice that replays thinking on most turns.